The import line is where a vineyard's harvest-tracking worker stops: Python cannot find `streamable_http_client`. The project's lockfile pins an `mcp` release from an earlier prototype.

To wrap a Model Context Protocol (MCP) server as custom tools for Claude Managed Agents (beta), where a self-hosted sandbox worker calls the server on the agent's behalf, Python needs the Anthropic SDK's `mcp` extra plus a recent enough MCP SDK:

```bash
pip install "anthropic[mcp]" "mcp>=1.24"
```

The floor is 1.24 because that release renamed `streamablehttp_client` to `streamable_http_client`. The two names differ only by an underscore, which makes the mismatch easy to miss. With the newer package installed, the import reads:

```python
from mcp.client.streamable_http import streamable_http_client
```

Both the script that declares the tools on the agent and the worker that serves them use this same import.